**Review notes on a cost-reduction change to a Claude API assistant's system prompt**

The change under review aims to cut cost for a tool-using assistant with streamed replies. The proposed prompt lines are:

```text
Verify twice before answering.
Be maximally thorough.
Keep replies brief.
```

**Lines 1 and 2: examine these first.** Both trigger actions. In benchmark measurements, a "verify twice" instruction added 48% to cost per case by way of duplicated lookups and re-deliberation, and "be maximally thorough" added 39% by way of unnecessary tool calls. Please run the eval without them and compare.

**Line 3: state the tradeoff.** The description calls the brevity cap a pure saving. Its saving comes from shorter replies, which may affect their quality. Add the before-and-after median reply length beside the cost figure.

**An argument the description misses.** If this assistant is latency-bound, line 3 deserves more weight than cost alone suggests. Users feel streamed tokens directly as waiting, so fewer output tokens also means lower perceived latency.

**The 11% citation.** The description presents a cut of about 11% in output tokens, with quality flat or up, as an established result. It is one customer's own report and no benchmark stands behind it. Label it as a practitioner report and rely on our eval for the actual number.

**The claim that variants "tied".** Name the metric. A tie is relative to what was measured: in one two-cell prompt ablation, the cells matched exactly on the held quality gate while a partial-credit diagnostic shifted. Please list the diagnostics along with the gate result so that reviewers can see whether anything else changed.